"If you rely on a tool for work, it should open like the rest of your apps and remind you when something needs your attention," Anthropic wrote in November 2026. It had observed Claude artifacts moving from shareable outputs, such as charts and webpages, to daily tools. Its examples were a tracker of orders due to ship that day and a meeting prep page drawing regularly on calendar and email. That reasoning lies behind "Install as app," which makes artifacts into Mac and Windows apps.